**If I start something in Claude in Chrome on my work laptop, is it stuck on that machine?**

It isn't. Sessions in Claude in Chrome belong to your account and not to the computer you began on, and every conversation is saved to your history. You can therefore begin a task in Chrome and continue it later on desktop or mobile without explaining the context a second time. Skills travel in the same way: one that you save in the extension's side panel will run from any surface, not only from the browser where you created it.